Who owns a Plugin determines which endpoints of the Claude platform's organization Plugins API describe its audience. If a member owns it, the shares granted by that owner are read with List Plugin Shares at `GET /v1/organizations/plugins/{plugin_id}/shares`. If the organization owns it, the relevant records are installation settings, which state the members the Plugin is for. Those are handled by three endpoints under `/v1/organizations/plugins/{plugin_id}/installation_settings`: List Plugin Installation Settings, Set Plugin Installation Setting and Remove Plugin Installation Setting.